**Q: The claim chart command in Claude for Legal's litigation plugin is patent-only, correct? What else is there for working up a case?**

It is not limited to patents. `/litigation-legal:claim-chart`, in the litigation-legal plugin of Anthropic's Claude for Legal repository, builds an element chart for either a patent or a civil cause of action.

Four other commands support case work:

- `/litigation-legal:chronology` builds or updates a chronology from sources and uploads.
- `/litigation-legal:deposition-prep` produces a deposition outline tied to case theory.
- `/litigation-legal:privilege-log-review` does a first-pass privilege log review with flags.
- `/litigation-legal:brief-section-drafter` drafts a section of a brief in house style.

Charts, outlines and brief sections from these commands are drafts that a lawyer reviews and verifies.